Staff at a regional library consortium ask Claude in Slack about interlibrary loans. The consortium's inventory tool looks up the saved catalog login by ID, and that lookup now fails with `404`, although nobody remembers removing anything.

The saved login is a credential in a Claude Tag Bundle, the container for secrets that Claude uses with outside services. One possible cause is that someone replaced its secret in claude.ai, which gives the credential a new ID and retires the old one. List the Bundle's credentials with the Claude Tag API (beta, Claude Enterprise organizations only) and find the entry by name. In Python, with a key that has `read:claude_tag`:

```python
import anthropic

client = anthropic.Anthropic()

credentials = client.beta.organization.claude_tag.bundles.credentials.list(
    "capp_011CZkZjLP1cWxj5EtMmdgbq"
)

for credential in credentials:
    print(credential.id, credential.display_name)
```

The list is newest first, and the loop fetches more pages as needed. Store the new ID in the tool.